Approved brand resources and brand decisions often end up pinned in Slack, so a search for a company's brand materials should include what has been pinned in the #brand and #marketing channels. That reasoning is behind the pinned-messages step in the Slack search strategy used by discover-brand, the brand discovery skill of Tribe AI's Brand Voice plugin.